For a quarterly summary at a vinyl-record distributor, a developer has to count the Claude safeguards that reviewers say are really there. The draft query lumps "we did it" together with "we can live with it".

Those are different statements in Security posture, the claude.ai page that compares settings with Anthropic's recommended controls. A reviewer's recorded statement about a control is an attestation, and it takes one of three values. `completed` says the control is in place. `control_failed` says it is not. `accepted_risk` also says it is not in place, and adds that the organization accepts the risk.

```python
STATES_IN_PLACE = {
    "completed": True,
    "accepted_risk": False,
    "control_failed": False,
}
```

The count should use these attestation values and not the result, because an accepted risk in effect rates an automatic or manual control as `passed`.